**Which Claude models take both adaptive and budgeted thinking, and what should new code send?**

Three models accept both `thinking` types in the Messages API, and on all three the one to send is `"adaptive"`, where Claude determines whether and how much to think. The alternative, `"enabled"`, is extended thinking against a token budget.

Their other behavior differs:

| Model | No `thinking` field | `"disabled"` | `"enabled"` |
| --- | --- | --- | --- |
| Claude Opus 4.6 | Off | Off | Extended, deprecated |
| Claude Sonnet 4.6 | Off | Off | Extended, deprecated |
| Claude Mythos Preview | Adaptive | 400 error | Extended |

So on Opus 4.6 and Sonnet 4.6 you need to include `{"type": "adaptive"}` to get any adaptive thinking, while Mythos Preview already does it by default and can't be switched off with `"disabled"`.